An organization with neither 30-day data retention nor eligibility to use the model with zero data retention will see its Claude API requests to Claude Opus 5.6 rejected with a 400 error. The cause is the data retention requirement that this model carries. Using zero data retention is not the test in itself; what counts is eligibility to use Claude Opus 5.6 (`claude-opus-5-6`) that way. For that reason, zero-data-retention customers check the model-specific data retention requirements first, and so do cloud platform users.